A finance partner reviewing a proposal for AI-assisted security investigations asks how long one case takes and how much work happens inside it. Anthropic has published figures for CLUE, the Claude-powered detection and response platform that its Detection Platform Engineering team built. It reported that what would take hours of manual correlation work runs in three to four minutes. Across investigations, CLUE averages 25 tool calls and nearly 11 queries per session. Anthropic describes that volume as far more than an analyst could reasonably execute manually, and says it comes with higher precision. The tool-call count matters because each of those calls would otherwise require opening a separate console or switching to a different interface. These are Anthropic's own numbers, drawn from investigations on its internal systems.